Explore is a page in Claude for finding artifacts that coworkers share and building on them. Anthropic announced it in the Claude changelog on December 9, 2026, under the title "Explore is now in beta." At the time of that announcement, the page was in beta and available on two surfaces, web and desktop. The changelog entry lists Claude as the product and Artifacts as the feature.